**Object entries and `$packageManagers` on versions before 20.3155.0**

Object entries and `$packageManagers` in `allowedEgressHosts`, the egress allowlist of Claude Desktop on third-party (3P), need Claude Desktop 20.3155.0 or later. An object entry pairs `host` with `tools`, `surfaces`, or both:

```json
{ "host": "*", "tools": ["WebFetch"] }
```

Earlier versions ignore both kinds of entry. When a list contains nothing else, an earlier version reads it as empty. Shell commands and Web Fetch in the Claude tab then reach no host, and Claude can't open any site in the built-in browser. Add these entries only after your devices run 20.3155.0 or later.